**The Additional CA cert(s) row in `/status`**

**Additional CA cert(s)** is a row that Claude Code's `/status` command shows in an interactive session. It displays the path held in `NODE_EXTRA_CA_CERTS`, the variable that points Claude Code at a custom CA (Certificate Authority) file. The row reports the path only, with no check that the file loaded. For confirmation, start with `claude --debug` and look in the log for a line like this:

```text
CA certs: Appended extra certificates from NODE_EXTRA_CA_CERTS (/etc/ssl/certs/corp-ca.pem)
```